**I'm putting together basic company profiles, things like what a firm does, other names it goes by and who it competes with. Which tools in the S&P plugin for Claude should I be looking at?**

S&P - Deterministic Retrieval, the Kensho-built plugin for S&P Global data, includes these company-information tools:

- `get_info_from_identifiers`
- `get_company_other_names_from_identifiers`
- `get_company_summary_from_identifiers`
- `get_company_description_from_identifiers`
- `get_competitors_from_identifiers`
- `get_business_relationship_from_identifiers`

Going by the names, summary and description are separate tools, as are competitors and business relationships. Company-specific research is one of the uses that the plugin's Claude marketplace listing calls ideal.